**Q: I submitted a big Message Batch to the Claude API from Python and then spotted a typo in the prompt. How do I stop it?**

Pass the batch's ID to `client.messages.batches.cancel()`. A Message Batch is a group of Messages API requests that Claude processes asynchronously, and the Anthropic Python SDK cancels one like this:

```python
import anthropic

client = anthropic.Anthropic()

# message_batch is the object returned by client.messages.batches.create(...)
cancelled = client.messages.batches.cancel(message_batch.id)
print(f"Status: {cancelled.processing_status}")  # "canceling"
```

The call returns a batch object, and its `processing_status` field reads `"canceling"`. Mind the spelling if you compare against that string: the value has a single "l". Later, when you read results with `client.messages.batches.results(message_batch.id)`, one of the result types to handle is `"canceled"`.